# One request in three notations: Rust, `ant` and cURL

A minimal Claude Messages API request carries three things: a model, a maximum token count and a list of messages. Seeing the same greeting to Claude Opus 5.6 written three ways shows which parts belong to the API and which belong to the tooling.

**Raw HTTP.** cURL exposes everything, including the endpoint and three headers for authorization, API version and content type.

```bash
curl https://api.anthropic.com/v1/messages \
  -H "Authorization: Bearer $(ant auth print-credentials --access-token)" \
  -H "anthropic-version: 2026-10-21" \
  -H "content-type: application/json" \
  -d '{
    "model": "claude-opus-5-6",
    "max_tokens": 1024,
    "messages": [{"role": "user", "content": "Hello, Claude"}]
  }'
```

**The CLI.** The bearer token above is printed by `ant`, Anthropic's CLI. It can also send the message itself, turning the body fields into flags.

```bash
curl -fsSL https://platform.claude.com/install/ant.sh | sh
ant messages create \
  --model claude-opus-5-6 \
  --max-tokens 1024 \
  --message '{role: user, content: "Hello, Claude"}'
```

**The Rust SDK.** This SDK is in beta and ships on crates.io under the name `anthropic`. Run `cargo add anthropic`, then `cargo add tokio --features macros,rt-multi-thread` for the async runtime.

```rust
use anthropic::{
    Client,
    types::messages::{MessageCreateParams, MessageParam, Model},
};

#[tokio::main]
async fn main() -> anthropic::Result<()> {
    let client = Client::from_env()?;
    let params = MessageCreateParams::builder()
        .model(Model::ClaudeOpus5_6)
        .max_tokens(1024)
        .messages([MessageParam::user("Hello, Claude")])
        .build();
    let message = client.messages().create(params).await?;
    println!("{}", message.text());
    Ok(())
}
```

| Value | cURL body | `ant` flag | Rust builder |
| --- | --- | --- | --- |
| Model | `model` | `--model` | `.model(...)` |
| Token limit | `max_tokens` | `--max-tokens` | `.max_tokens(...)` |
| Input | `messages` | `--message` | `.messages(...)` |

The model is the string `claude-opus-5-6` in cURL and the CLI, and `Model::ClaudeOpus5_6` in Rust. The CLI flag `--message` is singular, while the other two names are plural.